The Claude Code error "Remote Control is only available when using Claude via api.anthropic.com" names the thing that routed the session away from the Anthropic API, for example `CLAUDE_CODE_USE_BEDROCK` or a custom `ANTHROPIC_BASE_URL`. Remote Control lets you drive a local session from a browser or the Claude mobile app. If you have an eligible claude.ai login, unset the named variable, delete it from the `env` key in your settings if you put it there, and restart the session.